# Design Review Questions: Receiving and Routing Events with Rivet

These questions draw on two scenarios in the rivet-sdk skill of the partner-built Zoom plugin, found in the anthropics/knowledge-work-plugins repository: the multi-tenant event router and the AWS Lambda event receiver.

**What does a multi-tenant event router consist of?**
It consists of one or more Rivet modules, backed by external stores for tokens and state. "Multi-tenant" means that the service handles events on behalf of more than one tenant.

**In what order does it act?**
A webhook is received first. The router works out the tenant and token context, carries out the API action to which the event was routed, and persists audit and retry state as its last step.

**Is an in-memory token store enough?**
The skill lists relying on one alone as a risk, because a restart loses the tokens.

**What about webhook events that are retried?**
Lacking idempotency for them is the router's second listed risk. An idempotent handler produces the same result when an event is processed again.

**How is a client wired for AWS Lambda?**
The Lambda scenario instantiates a product-specific client with the first fragment below. The exported Lambda handler then delegates to the handler that comes from the second.

```js
receiver: new AwsLambdaReceiver(...)
```

```js
await client.start()
```

**How is local parity reached for the Lambda deployment?**
The scenario names API Gateway and serverless-offline for that purpose.